**How do I get a list of every Artifact our organizations own?**

*I administer a parent organization with several child orgs, and I want one inventory of the Artifacts people have published. Is there a single call for that?*

Yes. The Claude Compliance API has a List Code Artifacts endpoint, `GET /v1/compliance/apps/code/artifacts`. It returns Artifacts owned by the organizations under your parent organization, so you don't have to query each child separately. Results arrive in a `data` array sorted by Artifact identifier, not by creation time, and they are paginated: follow `next_page` until it is absent.

```bash
curl https://api.anthropic.com/v1/compliance/apps/code/artifacts \
    -H 'anthropic-version: 2026-10-21' \
    -H "Authorization: Bearer $ANTHROPIC_COMPLIANCE_API_KEY"
```

Each entry has an `id`, which is a tagged ID such as `cart_01Tu9VwXyZaBcDeFgHiJkLmN`.